**Q: When is a step-by-step chain of agents the wrong choice?**

A: Anthropic's "Building Effective AI Agents" guide advises against sequential workflows, where agents pass work along a predetermined path, in three situations. The first is a process with only a few stages that a single agent can accomplish effectively. The second is work in which agents need to collaborate rather than hand off to one another. The third is a workflow that requires backtracking or iteration. In each of these cases the guide says to avoid the sequential pattern.